**Briefing: the YouTube Transcriber plugin for Claude**

YouTube Transcriber is a plugin listed in the Claude marketplace at claude.com/marketplace/plugins/youtube-transcriber. Its listing summarizes it in one line: "Transcribe YouTube videos and playlists using browser-based caption extraction — free, no API key needed." The page offers an "Add to Claude" link.

**What it contains.** The listing's "What's included" area names a single component, a skill called youtube-transcriber. This skill carries out the transcription, and it handles both individual YouTube videos and playlists.

**How it gets the text.** According to its description, the youtube-transcriber skill works by extracting auto-generated captions directly from the browser. This is what the listing means by browser-based caption extraction: the transcript comes from the video's automatically generated captions, which the skill pulls out through the browser.

**What it is said to require and cost.** The skill's description makes three claims, namely that it needs no API key, that it needs no external service, and that it is "completely free." The plugin's own summary line states two of the same points, that it is free and that no API key is needed. These statements come from the marketplace listing itself.

**How it is invoked.** The skill's description lists trigger phrases, meaning wording in a request that sets the skill off. Among them is "transcribe this video", which appears first in the list.